# True or false: Claude Fable 5.2 and Claude Mythos 5.2

**1. Claude Mythos 5.2 is the more capable of the two models.**
False. `claude-fable-5-2` and `claude-mythos-5-2` have the same capabilities, accept requests under the same rules, and treat thinking blocks alike. Availability and rate limits are where they differ.

**2. Any Claude API organization can call Claude Mythos 5.2.**
False. It is open only to organizations verified through one of Anthropic's verification programs, such as the Cyber Verification Program. To ask for access, apply to the program that covers your use case or contact your Anthropic account team. Claude Fable 5.2, by contrast, needs no access approval on the Claude API.

**3. Traffic to Claude Fable 5.2 counts against the limit that Claude Fable 5.1 uses.**
False. Claude Fable 5.1 and Claude Fable 5 share a combined rate limit, and Claude Fable 5.2 has a separate one.

**4. Traffic to Claude Mythos 5.2 counts against the limit that Claude Mythos 5.1 uses.**
True. One combined limit covers Claude Mythos 5.2, Claude Mythos 5.1 and Claude Mythos 5.

**5. Sending a Claude Fable 5.2 thinking block from an unrelated account makes the request fail.**
False. Thinking blocks from either 5.2 model work only in the account that produced them or in a linked account, but the API handles a foreign block by dropping it before the model receives it. The request still succeeds.

**6. Neither 5.2 model can run on Priority Tier.**
True. Priority Tier supports neither one. Fast mode is a separate matter: both models support it in Messages API requests, on the platforms listed for each model. A Claude Managed Agents agent moving to either model must drop `speed: "fast"` from its `model` object.